Getting a token doesn't prove that an agent holds the role for a scope. With workload authorization grants from a self-hosted Claude Managed Agents deployment exchanged at Keycloak, an agent missing a role obtains a token anyway. The only barrier left is on the receiving side, where the MCP server, set up by its owner, applies its audience and scope checks.